**Q: How does the tres-cost-basis skill have Claude handle an org that may or may not have a costing method configured?**

A: The skill, from the TRES Finance plugin for Claude Code, tells Claude to fetch the current strategy first. If a valid `defaultStrategy` such as FIFO or LIFO comes back, Claude states it and proceeds. If the query returns null or an error, Claude lists all available methods, asks the user to choose and saves the choice with the update mutation:

```graphql
mutation UpdateCostBasisStrategyByDate(
  $defaultStrategy: CostBasisStrategy!,
  $strategyPeriods: [CBStrategyPeriodInput]!
) {
  updateCostBasisStrategyByDate(
    defaultStrategy: $defaultStrategy,
    strategyPeriods: $strategyPeriods
  ) {
    success
    message
  }
}
```

A user who wants just a single default gets an empty `strategyPeriods` array:

```json
{
  "defaultStrategy": "FIFO",
  "strategyPeriods": []
}
```

The mutation replaces all existing periods.